Links can reach an agent from several places: a user's message, a search result, or the output of a custom tool. Priya, who builds a study assistant for a language school, asks which of them the agent is allowed to open.

In the Anthropic Terraform provider's `anthropic_beta_agent` resource, that is decided by `url_sources`, an optional attribute of `web_fetch` under `tools.agent_toolset_20260401.configs`. It sets which sources contribute URLs that the `web_fetch` tool may fetch. Omitting it allows every source, which is the case in this configuration:

```terraform
configs = [{ web_fetch = { enabled = true } }]
```

To narrow things, Priya adds `url_sources`, which has three optional parts. `user_input` covers URLs in the text of user messages, `server_tool_results` covers results of `web_search` and `web_fetch`, and `client_tool_results` covers results of custom tools. Each defaults to "all".